Seven areas make a brand voice document complete, according to a checklist in Anthropic's Marketing plugin. The document describes the brand as though it were a person (Brand Personality), then covers Voice Attributes, Audience Awareness, Core Messaging Pillars and Tone Spectrum. It sets grammar, formatting and language rules (Style Rules) and lists preferred and avoided terms (Terminology). The checklist is the Brand Voice Documentation Framework of the `brand-review` skill, usable for judging content or for helping a user write such a document.